**I poll Managed Agents events in Python with `requests` and `timeout=(5, 60)`. That guarantees the call ends within about a minute, right?**

It doesn't. The read timeouts in `requests` and `httpx` apply per chunk, and the clock restarts every time a byte arrives. That holds for `timeout=(5, 60)` and for `httpx.Timeout(120)`. Neither library includes a timeout on total wall-clock time.

So a response that trickles in can keep your call blocked indefinitely. Heartbeats can do it, and so can a wedged chunked-encoding body or a misbehaving proxy. For Claude Managed Agents, either enforce your own deadline around each request or use the SDK's `client.beta.sessions.events.list()` and `client.beta.sessions.events.stream()`.